A regional manager for a drinks brand needs a first ad quickly. If it performs well, she will want versions for a second flavor, for a different ad format and for customers who speak Spanish.

OpenArt, the AI video agent platform powered by Claude, describes a two-step approach on its Claude Marketplace listing under the heading "Start fast, scale fast." A user begins with ready-made presets. Once something works, the user turns it into variants for new products, formats, audiences and languages. For the manager, a preset gets the first ad started. The second flavor then counts as a new product, the other ad shape as a new format, and the Spanish version as a new language. A version aimed at a different group of buyers would be a variant for a new audience.